**Shortest way to stream when nobody watches the output**

*My Rust worker writes Claude's reply to a file once it's done. There's no UI, so partial text is useless to me. Do I still have to write the `try_next()` boilerplate?*

You can drop it. With the Claude API Rust SDK, looping over events is optional when the complete message is all you want. Open the stream with `accumulate()`, which makes it build the final message, and await `final_message()` immediately:

```rust
let mut stream = client.messages().create_stream(params).accumulate().await?;
let message = stream.final_message().await?;
```

This form is handy when streaming is required anyway, as it is for `max_tokens` above 21,333, where `create()` fails before sending under the default timeout. The request is still a stream, so the SDK won't retry it after it starts.